`claude_code_review_config_updated` in the Claude Compliance API (`GET /v1/compliance/activities`) records Claude Code Review configuration being enabled or disabled for an organization. `claude_code_review_repository_added` and `claude_code_review_repository_removed` record repositories joining or leaving the org-level configuration, and `claude_code_review_repository_updated` records an update to a repository's configuration. `claude_code_review_promo_enrolled` records an organization admin enrolling the organization in a Claude Code Review promotion, for example by claiming promotional credits.